The `Authorization` header of a Create Action URL request on the Claude API takes a different bearer value depending on where the request goes. On Google Cloud (Anthropic managed), the value is an access token printed by `gcloud`. At `api.anthropic.com`, the value is an Anthropic API key.

```bash
# Google Cloud (Anthropic managed)
-H "Authorization: Bearer $(gcloud auth application-default print-access-token)"

# api.anthropic.com
-H "Authorization: Bearer $ANTHROPIC_API_KEY"
```